**Q: How do I roll back the `allow-scripts` change I made so Claude Code would install under npm 12, and what happens afterwards?**

You have two options. To keep other packages on the list, set `allow-scripts` again in your user npm config with `@anthropic-ai/claude-code` left out. To drop the entire list, run:

```bash
npm config delete allow-scripts --location=user
```

That delete removes every package in the list, not only Claude Code, so run `npm config get allow-scripts` beforehand to see what it contains.

Expect a consequence on npm 12: after your next Claude Code update, `Error: claude native binary not installed.` returns, because npm again skips the postinstall step that places the binary. Moving to the native installer avoids that, since its updates don't use npm.